Set Plugin Installation Setting requests in the Claude Plugins API (Claude Enterprise organizations only) should be sent one at a time for a given Plugin. When several writes for the same Plugin arrive together, the server handles them one after another and can answer some with `503` instead of applying them. That `503` carries `x-should-retry: true`. The write is safe to repeat: wait a second or two, then send it again.